A developer wiring a ticketing company's database to a commerce agent reasons that since the agent only acts on ids it has already read, his backend can skip checking who an order or ticket belongs to.

The commerce-trust-safety skill in the anthropics/commerce-agents repository says otherwise. Two questions remain the backend's check against its own store. One is whether the principal, the authenticated party behind the session, owns the record, such as an order, ticket or listing. The other is whether the step a call depends on has happened. Provenance only shows that the session has read an id. In the skill's words, "an id having provenance does not make it theirs or ready." His backend methods should therefore look up ownership and the state of any earlier step in the store for the calls that depend on them.